# Worked example: a professional, three-segment video in Turkish

Suppose a user has a three-segment video generated with the QuickDesign CLI and asks Claude for clean, professional Turkish captions. The QuickDesign skill in the anthropics/claude-plugins-community repository guides each choice through its auto-subtitle reference.

Which file gets captioned comes first. There are three segments, but Claude runs `quickdesign video subtitle` once, on the final concatenated video, and never on the individual pieces. The reason the skill gives is timing: one pass keeps it continuous, so captions do not restart at the cuts between segments.

Next is the style preset, a baseline of font, size and layout chosen with `--style`. Words like "clean" and "professional" point to `minimal`, which uses Inter at size 60 with 8 words per line and no animation. Turkish needs `--language tr`, because the default is `en`.

```bash
quickdesign video subtitle ./final.mp4 \
  --style minimal \
  --language tr \
  -o ./final-tr-subbed.mp4 --wait
```

If the user then asks for a single word at a time, Claude does not add `--words-per-line 1` to this command. The skill treats that combination as defeating the point of `minimal`; single-word lines are a choice that belongs to the `tiktok` style.

The user might also ask whether generation and captioning can happen in one command. At the time the reference was written, they could not be chained that way yet. It described `--auto-subtitle <style>` on `quickdesign video generate` as planned and not yet shipped. That flag was intended to start auto-subtitle on its own after the final concat, producing a full UGC (user-generated content) ad with captions, and `--no-auto-subtitle` was to turn the behavior off.